Playground is located under Build in Anthropic's Claude Console. The screenshot accompanying the changelog entry "Workbench is now Playground" shows the Playground page with its templates, and Playground is selected under Build. It is the tool previously named Workbench, used to try a model or an API feature before writing any code.